The Zoom plugin's quick reference table of Zoom Video SDK for Web events ends with the Device and Network categories. Device contains `device-change` and `device-permission-change`. Network contains `network-quality-change` and the events written as `*-statistic-data-change`, a pattern that matches `video-statistic-data-change` and `audio-statistic-data-change`. The plugin is a partner-built Claude plugin in Anthropic's knowledge-work-plugins GitHub repository.

```typescript
client.on('device-change', () => {});
```